**The simplest place to put a list of Agent Skills**

A developer who wants the simplest, more broadly compatible way to show available Agent Skills to a model should first check whether the model has a file-reading tool. If it does, the developer can write a few short lines on how to use skills, follow them with the skill catalog (the list of skill names and descriptions) under its own label, and include both in the system prompt. This approach is the system prompt section; the common alternative embeds the catalog in the description of a dedicated skill-activation tool.